A crossword publisher maintains an internal catalog page of its agents: the clue writer, the grid checker, the difficulty rater. Someone edits it by hand, and it is usually out of date.

Webhooks in Claude Managed Agents (beta, header `managed-agents-2026-04-01`) can keep the catalog current. Four events track the lifecycle of the agent resources in a workspace: `agent.created`, `agent.updated`, `agent.archived` and `agent.deleted`. They describe the agents as resources and are distinct from the agent events delivered on a session's event stream.

`agent.updated` has a narrow meaning: a new version of the agent was published. An update that does not create a new version does not trigger it, so the catalog cannot count on hearing about every edit. For the first three events the handler fetches the agent with a `GET` call. After `agent.deleted` nothing is left to fetch, and the entry can be removed at once.